**Q: Our practice runs on half a dozen different systems. What kinds of tools do the new Claude for Financial Advisors connectors actually cover?**

Six categories are covered by the new connectors in Anthropic's Claude for Financial Advisors: CRM (client relationship records), custodian, portfolio reporting, financial planning software, estate tools and meeting capture. A connector lets Claude access an outside provider, so that an advisor can work with a client's information in one place. As examples, the Charles Schwab connector supplies custodial data, the Orion connector supplies portfolio reporting and Redtail CRM insights, and the Conquest Planning connector supplies a planning engine.